**Q: I had a long back-and-forth with Claude in Slack yesterday, and this morning I went to claude.ai to pick it up, but it's nowhere in my chats. Did it get lost?**

Its absence from claude.ai is expected. Conversations you start with Claude in Slack don't appear in your claude.ai chat history, because each platform keeps its own conversation history. Look for yesterday's exchange in Slack, where you began it.

Be careful about one action if you want to keep that conversation: when you disconnect, your Slack conversations with Claude are deleted within 30 days. Disconnecting in the hope of syncing the two histories would put the Slack conversation on that deletion schedule.